"Where would we even look?" asks the developer of a farm-equipment parts finder after its Claude API bill grows. She has a token profile and no way to turn it into priorities.

A Claude API cost review usually sizes four savings ceilings, each the most a change could save on the spend it touches:

- **Prompt caching:** input that is shared and byte-stable across requests, repriced at the cache-read rate of the model in use.
- **Batch processing:** 50% of standard-tier spend that nobody is waiting on.
- **Input hygiene:** the share of input spend on reference material, tool schemas or oversized media that could be removed or deferred.
- **Effort or model changes:** published tradeoff curves applied to the biggest spend concentrations, given as a range.

Before sizing, she drops any lever her platform lacks, since first-party availability does not automatically carry over to Bedrock, Vertex or Foundry.